On the **User events** tab of an OAuth app in the Claude Console, a developer sees sign-ins from the last 28 days made through signing in with Claude, a beta feature. A **Connection ID** appears only for a sign-in that has a sign-in connection, the lasting link between the app and the user's Claude account. **Identity** shows the `sub` from the user's ID token claims when the sign-in used the `openid` scope.